A public library is re-tagging its catalog. For each book, an asynchronous Claude request proposes subjects, and a callback writes them to a slow database. Small batches fly, but on the full catalog the supposedly non-blocking import thread freezes for seconds.

Those callbacks run on the completion executor of the Anthropic Java SDK client, which also starts async requests and processes responses. By default it has up to 64 threads. With all 64 waiting on the database, new work runs on the thread that submits it, and that may block the thread that made the call or one of the HTTP client's threads.

Blocking callbacks call for a custom executor, passed through the `completionExecutor` builder method, which is available in the latest version of the Java SDK:

```java
AnthropicClientAsync client = AnthropicOkHttpClientAsync.builder()
    .fromEnv()
    .completionExecutor(Executors.newVirtualThreadPerTaskExecutor())
    .build();
```

Below Java 21, substitute `Executors.newCachedThreadPool()`.